**Q: I write fairly long skills and invoke several per session. What happens to them when Claude Code compacts, and should it change how I lay out `SKILL.md`?**

It should. After compaction, Claude Code adds the bodies of invoked skills back into context, subject to two token limits:

- **Per-skill limit.** A large skill is truncated to fit the cap.
- **Total limit.** Once the overall budget is exceeded, the oldest invoked skills are dropped first.

Truncation keeps the start of the file and cuts what follows, so place your most important instructions near the top of `SKILL.md`. With several skills in play, the ones you invoked earliest are the first to go when the total budget runs out.